**Archive call on a federation rule timed out. Safe to retry?**

Yes. The Claude API's Archive Federation Rule endpoint, `POST /v1/organizations/federation_rules/{federation_rule_id}/archive`, is idempotent. If the first request went through and the rule is already archived, a second request returns the rule with its original `archived_at` timestamp rather than a new one. The `archived_at` value therefore keeps recording when the federation rule (the rule binding an external OIDC identity to Anthropic) was first archived, however many times the call is repeated. The retry needs the same kind of credential as the first attempt: an OAuth access token with the `org:admin` scope.